Marisol, a dental hygienist, logs in to four different apps every Sunday to check her checking account, her credit card, her car loan, and a brokerage account, then copies the numbers into a notebook. She wants one view and a way to ask where the money went.

Personal Finance in Claude fits this. It links bank, credit card, loan, and investment accounts to Claude, shows balances and spending on one page, and lets her ask Claude questions about her own money. The feature is in beta on Pro, Max, and Ultra plans in the US only.

It won't pay her loan or rebalance the brokerage account. Personal Finance can only read accounts: it can't move, manage, or invest money, and it isn't designed to give investment advice.